**True or false: interleaved thinking on Microsoft Foundry**

Claude can reason between tool calls, a feature named interleaved thinking. Judge each statement about using it through the Messages API on Microsoft Foundry, then read the answer.

**1. Both Foundry variants list the same models.**
False. Microsoft Foundry (hosted on Azure) covers fewer. Only the Anthropic-hosted variant lists the Claude Fable and Claude Mythos models, Claude Opus 5.6, Claude Opus 4.7, Claude Opus 4.6, Claude Sonnet 4.6 and, in beta, Claude Opus 4.5.

**2. Claude Sonnet 5.6 has Available status on Azure-hosted Foundry.**
True. It is one of seven such models, alongside Claude Sonnet 5.5, Claude Sonnet 5, Claude Opus 5.5, Claude Opus 5, Claude Opus 4.8 and Claude Haiku 5.5.

**3. Anthropic-hosted Foundry matches Claude Models on Google Cloud (Google managed).**
True. The feature is available on identical models in both places: Claude Haiku 5.5; Claude Sonnet 4.6, Claude Sonnet 5, Claude Sonnet 5.5 and Claude Sonnet 5.6; Claude Opus 4.6, Claude Opus 4.7, Claude Opus 4.8, Claude Opus 5, Claude Opus 5.5 and Claude Opus 5.6; Claude Fable 5, Claude Fable 5.1 and Claude Fable 5.2; and Claude Mythos 5, Claude Mythos 5.1 and Claude Mythos 5.2.

**4. Claude Opus 5.6 must be listed for Azure hosting, because Claude Opus 5.5 is.**
False. Claude Opus 5.5 appears for both variants, and Claude Opus 5.6 appears only for Microsoft Foundry (hosted on Anthropic).

**5. Interleaved thinking is eligible for zero data retention with no exceptions.**
False. The feature is eligible for zero data retention (ZDR) on the `/v1/messages` endpoint, but Covered Models are subject to restrictions.